The greenhouse controller at a plant nursery has a small HTTP interface, and the staff's existing script signs in to it with HTTP Basic authentication. The account has a name but no password. The developer wonders whether to leave the password out when giving Claude access.

A `basic` credential in a Claude Tag Bundle sends a username and password with HTTP Basic authentication. In the Claude Tag API, a beta for Claude Enterprise organizations only, both `username` and `password` are required, so the field must be present. It may hold an empty string:

```json
{
  "type": "basic",
  "username": "YOUR_USERNAME",
  "password": ""
}
```

This object goes in the credential's `auth` field. Some services take their API key in `username`. Both fields are secret, which means API responses leave out the username as well as the password.